**I tuned `temperature` and a thinking budget carefully on Claude Opus 4.6. Can I reuse those values with Claude Opus 5.6?**

Neither carries over. Claude Opus 5.6 rejects thinking budgets, and it rejects the sampling parameters `temperature`, `top_p`, and `top_k`. Remove them from your Messages API requests, since they can produce a 400 error.

Thinking is always on with Claude Opus 5.6. Omit `thinking` or set its type to `"adaptive"`; to get less thinking, lower the effort level.

Check costs while you're there. The per-token price is below that of Claude Opus 4.6, yet the same text can take more tokens on Claude Opus 5.6, so the cheaper rate doesn't by itself tell you the total. More differences are covered in the checklist for Claude Opus 4.6.